# Troubleshooting: List Memories results look wrong

These entries cover List Memories, the beta Claude API endpoint (`GET /v1/memory_stores/{memory_store_id}/memories`) that lists the text documents, called memories, in a memory store.

**Only 20 items arrive, although the store holds more.** Twenty is the default page size. Raise the `limit` query parameter, which accepts 1 to 100, and keep paging. When the response's `next_page` holds a string, send that string as the `page` query parameter on the next request. The first request omits `page`, and the last response has `next_page` set to `null`.

**The request says `limit=100`, but pages stop at 20.** Look for `view=full` in the query. A page in the full view holds at most 20 items. Either accept the smaller pages and follow `next_page`, or go back to `view=basic` for pages of up to 100.

**Every memory shows `"content": null`.** The `view` parameter defaults to `basic`, which sets `content` to `null`. Request `view=full` to include the text, with the 20-item cap that comes with it.

**Nested memories are missing, and `memory_prefix` items appear instead.** The request used `depth=1`, which lists only the direct children of `path_prefix` and groups deeper memories into those directory markers. Drop the parameter or send `depth=0`, the default, to list everything below the prefix.

**Asking for two levels at once.** The `depth` parameter has a maximum of 1, so the choices are everything below the prefix or direct children only.

**A full page contains fewer memories than `limit`.** Both `memory` and `memory_prefix` items count toward the limit. A 20-item page with 6 markers holds 14 memories.